For years of maintenance logs from a wind farm, a developer built a summarize-then-merge pipeline because the logs never fit into one request. Details get lost at each merge, and the final report is thin.

Claude Opus 5 (`claude-opus-5`) suits this job. Released on July 24, 2026, as a step-change improvement over Claude Opus 4.8, it came with a 1M token context window that was both the default and the maximum, and with 128k max output tokens. Logs that fit within that window can go in together, and a long report can come back in one response. Anything beyond 1M tokens still needs splitting.

Effort was named the primary control for steering Claude Opus 5, with five levels: `low`, `medium`, `high`, `xhigh` and `max`. The developer reserves `max`, which is meant for capability-critical work, for the annual failure analysis.